**Questions to Ask Before Using Adspirer Retail Ads with Claude**

*Does it cover the ad platforms in use?*
Adspirer Retail Ads, a plugin found in the Claude plugin marketplace on claude.com, is for running Amazon Ads and Walmart Connect retail media from Claude. Its marketplace listing names those two platforms.

*How does it connect?*
The plugin relies on Adspirer's hosted Retail Ads MCP server. MCP, the Model Context Protocol, is a standard through which an AI application reaches external tools and data.

*Which performance numbers are available?*
The listing names four: spend, attributed sales (sales credited to the ads), ACoS and ROAS. ACoS is advertising cost of sales, or spend as a share of attributed sales. ROAS is return on ad spend, or attributed sales relative to spend.

*Is it limited to reporting?*
No. By the listing's account, the plugin also makes changes. It can create and optimize Sponsored Products campaigns, along with keywords, bids and budgets.

*Will a newly created campaign begin running right away?*
According to the listing, it will not, because the plugin creates new campaigns in a paused state.

*Who has the final say on money?*
The user does. The listing's wording is that "every spend change needs your approval." A user can therefore review ACoS, ROAS, spend and attributed sales, ask Claude for an adjustment, and still decide whether any change to spending goes ahead.